**scan-plugins pin check: symlinks, LFS and `assessed: false`**

The pin check in the scan-plugins GitHub Action (anthropics/claude-plugins-community), which looks for MCP servers launching unpinned packages, checks each entry out with symlinks as plain files and with no LFS smudge. If an entry's `.mcp.json`, `plugin.json` or `.claude-plugin` folder is committed as a symlink, or a manifest is stored through git LFS, the check neither follows nor fetches it. The entry then receives a `pin-state not assessed` warning and `assessed: false` in the `pin-scanned` output. This does not fail the job, even with `fail-on-unpinned-autoexec: true`. A consumer who wants to block it must gate on `assessed`.